Marta runs product at a design studio whose Mac app hosts live client reviews. She wants the meeting screen to carry the studio's look, to limit which tools participants can reach, and to let people share and mark up work, yet she worries about a release where her own interface has a problem. Scenario 2 of the macOS Meeting SDK scenarios in the Zoom plugin, a partner-built Claude plugin in anthropics/knowledge-work-plugins on GitHub, describes this as a "Media-rich custom meeting app."

The app in that scenario uses custom UI, an interface the team builds itself, for branded layout and controlled tool access. It integrates share, annotation and immersive features. For Marta's release worry, it keeps a default UI fallback, meaning the ready-made meeting interface stays available, and the reason given is release safety.